Editing the endpoint, the signing secret or the **Failure handling** setting for Inference hooks prompt checks has an effect on upload screening too, because the requests about claude.ai files rely on those same three items. Upload screening is likewise subject to shadow mode, to the rollout percentage and to **Limit by role**. The feature that shares this configuration is file checks, in beta for Claude Enterprise organizations, through which an AI security server allows or denies a member's upload.